**Append-only integration: three habits**

An append-only integration keeps thinking blocks valid under the prefix check that Claude Platform runs on models with preserved thinking. It follows three habits. Each assistant turn goes back exactly as the API returned it, including thinking blocks whose text is empty. The `system` and `tools` values are built once for each conversation, and that copy is sent every time. Every update is placed in a new message at the end and left there.